**The gap between two models sets the payoff**

Most tokens in a long agent run can come from an inexpensive Claude model and still yield results near those of a stronger model working solo, when the stronger one contributes guidance along the way. How much this buys depends on the distance between them. As the cheaper model gets closer in capability to the one advising it, the benefit gets smaller. Claude Platform's beta advisor tool implements this pairing, naming the roles executor and advisor.